During code review on a plant-care chatbot, someone flags the Python call below. The reviewer read that Google's endpoint wants the model in the URL and a version field in the body, and this code passes `model` as an argument with no version at all.

```python
from anthropic import AnthropicVertex

client = AnthropicVertex(project_id="MY_PROJECT_ID", region="global")
message = client.messages.create(
    model="claude-opus-5-6",
    max_tokens=1024,
    messages=[{"role": "user", "content": "Why are my fern's leaves browning?"}],
)
```

The code is correct. Those two rules are for cURL requests to Claude Models on Google Cloud (Google managed), and the Anthropic SDK handles both automatically. It moves the `model` value into the endpoint URL, and it sets `anthropic_version` to the API version that it uses with the Claude API.

Since this call uses Claude Opus 5.6, the project needs data sharing turned on or zero data retention approved for that model. Otherwise it returns a 403 error.